A developer setting up a workstation to deploy self-hosted Claude Managed Agents on Kubernetes needs five tools there: the `ant` CLI, `openssl`, `docker buildx`, `kubectl` and `helm`. The database must be PostgreSQL 16 or newer, at an address the cluster can reach. Access matters too. Since the process makes new namespaces, Roles and a ClusterRoleBinding, the account running it needs cluster-admin rights or something equivalent.